Aquarium hobbyists chat with a reef-tank advisor for months, and its developer wants to shrink the old water-test discussions while the last few replies keep their reasoning. On Claude Platform this is compaction with preserved thinking. The API writes a summary block that replaces older messages, and the thinking blocks in turns kept after that block can stay valid. The feature is in beta and works only on select models, Claude Fable 5.1 among them. It runs through the Messages API with the beta header `compact-2026-09-04`. In the Python SDK, `older_turns` holds the messages to summarize:

```python
summary = client.beta.messages.create(
    model="claude-fable-5-1",
    max_tokens=16000,
    system=SYSTEM,
    betas=["compact-2026-09-04"],
    thinking={"type": "adaptive"},
    messages=older_turns,
    compaction={"type": "summarize"},
)
```

`SYSTEM` must be the same system prompt that produced the kept thinking, and the kept turns must follow the block unchanged.